What does a Gradle project have to declare before its Java code can call Claude? A single dependency is enough for the core library. The Anthropic Java SDK, which gives Java applications access to the Claude API, is distributed as the artifact `com.anthropic:anthropic-java`. In a build script that uses Gradle's Kotlin DSL, version 3.27.0 is requested like this:

```kotlin
implementation("com.anthropic:anthropic-java:3.27.0")
```